A property manager in a mid-sized city wants to see her buildings on a working map and wonders whether Claude can draw on real geographic data, or whether she would have to supply coordinates by hand. The Mapbox connector answers that need. It is listed in the Claude marketplace at claude.com/marketplace/plugins/mapbox-mcp, where an "Add to Claude" button appears on the listing. The connector links Claude to Mapbox's location infrastructure, meaning Mapbox's live maps, place search, routing and current location data. Mapbox sums up the offering in its tagline: "Location infrastructure for AI. Build maps, dashboards, and apps with live location data." Once connected, the manager can describe the map she wants and have Claude build it from live Mapbox data.